**Java dev here, with a Rust sidecar coming. Do I hand-roll the POST to Anthropic's token endpoint on Cloud Run, or is there a setting in those SDKs?**

Skip the hand-rolling. The Anthropic SDK runs the Workload Identity Federation exchange and refresh loop once you supply the right option: `IdentityTokenConfig` in Java and `.identity_token()` in Rust. The name differs by language:

| Language | Option |
|---|---|
| Python | `identity_token_provider` |
| TypeScript | `identityTokenProvider` |
| Go | `option.WithFederationTokenProvider()` |
| Java | `IdentityTokenConfig` |
| C# | `IdentityTokenProvider` |
| PHP | `identityProvider` |
| Rust | `.identity_token()` |

Where the option takes a token provider, a Google Cloud workload should pass one that returns a fresh identity token from the metadata server. The SDK then exchanges that token for a Claude API access token and repeats the process before expiry.